`rbac_group_member_deleted` is the `type` that the Claude Enterprise Admin API returns when `DELETE /v1/organizations/rbac_groups/{rbac_group_id}/members/{user_id}` succeeds. The user leaves the group but keeps their organization membership. The response echoes `rbac_group_id` and `user_id`, and the request needs the `write:rbac_groups` scope. Expect 404 when the user is not in the group, and 400 when the group is `scim`, because the identity provider manages that membership.

```json
{
  "rbac_group_id": "rbac_group_01UvWxYzAbCdEfGhIjKlMn",
  "user_id": "user_01AbCdEfGhIjKlMnOpQrSt",
  "type": "rbac_group_member_deleted"
}
```